The experimental prompt tools APIs on Claude Platform are three endpoints for generating, improving, and templatizing prompts:

```
/v1/experimental/generate_prompt
/v1/experimental/improve_prompt
/v1/experimental/templatize_prompt
```

Their retirement date is August 17, 2026, the same day that access to the legacy Workbench in the Claude Console ends. Once the endpoints are removed, requests to them return an error.